**I've been poking around Claude plugins and came across the UserTesting one. My guess is that I just describe what I want in ordinary language and it handles the test from my chat window. Have I got that right?**

Yes, that matches how the UserTesting plugin for Claude is described in its Claude marketplace listing. Natural language is the way you work with it, and the listing names three things you can do that way: generate a test plan, configure and launch a test, and retrieve results. All three happen from your AI chat interface, so planning the test, sending it out and getting the results back are handled in chat.